`style_guide.md` is the document that the cookbook-audit skill in the anthropics/claude-cookbooks repository tells Claude to read first, every time, before auditing a notebook. The reason given is that it contains the canonical templates and the good/bad examples to reference. It covers four areas: problem-focused introductions with Terminal Learning Objectives (TLOs) and Enabling Learning Objectives (ELOs), prerequisites and setup patterns, core content structure, and conclusions that map back to the learning objectives.